For a shell script that needs to call Claude on Google's managed Agent Platform offering, cURL is a workable choice, and an Anthropic SDK program is another. One command-line tool is ruled out, though: Claude Models on Google Cloud (Google managed) has no support in the `ant` CLI.